`/contact_center/address_books` is the collection path for address books in the Zoom Contact Center API. According to the Zoom plugin's Contact Center inventory, GET on it lists address books and POST creates one. Appending `{addressBookId}` targets a single address book, which GET reads, PATCH updates and DELETE removes.

```
GET    /contact_center/address_books                  listAddressBooks
POST   /contact_center/address_books                  createAddressBook
GET    /contact_center/address_books/{addressBookId}  getAddressBook
PATCH  /contact_center/address_books/{addressBookId}  updateAddressBook
DELETE /contact_center/address_books/{addressBookId}  deleteAddressBook
```